A subtitle-translation service has an internal API client whose README annotates every path it calls. A new hire tidying that README sees a data-handling note beside the sessions path and asks whether the paths for defining agents and environments should carry it too, since they look like plain configuration.

They should. The data handling status of Claude Managed Agents, which is in beta, applies to three endpoints:

- `/v1/agents`
- `/v1/sessions`
- `/v1/environments`

The status is the same across them. Managed Agents is not eligible for HIPAA, and this covers all of its sub-features. It is also not eligible for Zero Data Retention (ZDR), except for self-hosted Managed Agents under Legacy ZDR. An agent holds the model, system prompt, tools, MCP servers, and skills; an environment configures where sessions run; and a session is the running instance, whose transcript persists until you delete it.